**When Claude Code runs a `headersHelper`**

`headersHelper`, the command that generates headers for a Model Context Protocol (MCP) server, runs fresh on each connection that Claude Code makes, both at session start and on reconnect. This happens once the trust rule for project and local-scope servers lets it run. Claude Code does not cache what the helper returns, which leaves any token reuse to your script.